**How a targeted survey audience is recorded**

When an admin targets an in-app survey by department or cost center, the Claude compliance activity feed keeps the selected values unaltered, in the form the organization's identity provider sends through SCIM. They appear in `audience_departments` and `audience_cost_centers`, and an empty list there means that attribute was not used for targeting. Groups are recorded as tagged IDs like "rbac_group_01HX..." in `audience_group_ids`. All three arrays are part of the `claude_survey_created` activity from `GET /v1/compliance/activities`.